**Q: Is it harmless to list a third-party MCP server for workload authorization grants? The token only passes between my self-hosted Claude Managed Agents server and theirs, doesn't it?**

The token doesn't necessarily stay there. Every token an MCP server receives through workload authorization grants is one it can use itself or pass on to someone else. It can also write a token into a tool result, and tool results join the session history, so the token would end up in that history. For this beta feature, which gets each agent an OAuth access token, list an MCP server only when you trust the operator who runs it.